**Webull plugin for Claude: can it change watchlists, or is it read-only?**

It can change them. The Webull plugin's listing in the Claude marketplace says users can manage their watchlists from the chat, and its tool list includes three watchlist tools:

- `create_watchlist`
- `add_watchlist_instruments`
- `delete_watchlist`

Going by their names, the first makes a new watchlist, the second adds instruments to one, and the third deletes a watchlist. These three stand out among the tools named on the listing because their names start with create, add and delete, while account and market data tools such as `get_account_balance` and `get_crypto_bars` start with get.